**Q: Am I right that Haloo orders its hits by how likely they are to be confused with my mark?**

Yes. Haloo's listing in the Claude marketplace states that trademark search results are ranked by likelihood of confusion. It adds that each result comes with a legal rationale, so a hit arrives with legal reasoning attached and not only a place in the list. According to the same Haloo Trademark Clearance listing, the ranked results of every search also carry conflict scores. The ranking method and the per-result rationale are Haloo's description of its own service.